**The Japan/India/Australia panel at Code with Claude: a half-hour slot, in both Japanese and English, correct?**

Correct on both points. "Same model, three different worlds: Japan, India, Australia" was scheduled from 13:15 to 13:45 on the Builder stage at Code with Claude, which made it a 30-minute session. Anthropic described it as a bilingual conversation in Japanese and English, moderated by Anthropic's Head of Community. In the same 13:15 to 13:45 slot, the Founder stage was scheduled to host "The last mile is the spec", a session marked as presented in Japanese.